A car-repair diagnosis tool written in Python uses type hints everywhere. Its maintainer wants one typed constant that makes a test request break whenever Claude's earlier reasoning stops matching the chat history.

The Claude Python SDK provides `BetaThinkingConfigParam` in `anthropic.types.beta`:

```python
import anthropic
from anthropic.types.beta import BetaThinkingConfigParam

client = anthropic.Anthropic()

THINKING: BetaThinkingConfigParam = {
    "type": "adaptive",
    "block_binding": {"prefix_mismatch_behavior": "error"},
}

reply = client.beta.messages.create(
    model="claude-fable-5-1",
    max_tokens=8192,
    betas=["compact-2026-09-04", "thinking-binding-controls-2026-08-01"],
    thinking=THINKING,
    messages=[{"role": "user", "content": "The engine stalls when cold."}],
)
```

Claude Fable 5.1 runs the prefix check, which compares each resent thinking block with the conversation that produced it. With `"error"`, a block that fails makes the request fail with a 400. The call goes through `client.beta.messages.create`, and the setting needs the `thinking-binding-controls-2026-08-01` beta header. The `compact-2026-09-04` header is there for compaction.